Nineteen turns into a chat, a 3D-printer troubleshooting agent starts failing with a 400 error. The only change on that turn: the code stopped offering the second-opinion model to save money.

The agent runs Claude Sonnet 5.6 as the executor (the model doing the work) and Claude Opus 5.6 through the advisor tool, type `advisor_20260301`, a beta feature of the Messages API. Dropping that tool from `tools` is the intended way to end consults. The catch is the history: when a request sends earlier thinking blocks back, taking the tool out mid-conversation can return a 400.

The fix is to set `prefix_mismatch_behavior` to `"drop_block"` on those requests. Deleting earlier `advisor_tool_result` blocks, which hold the past advice, is not required, so they can remain in the messages.